**Q: I'm new to the clinical-trial-protocol skill in Anthropic's life-sciences repository. What does its fourth step actually write?**

Step 4 is the subskill titled "Clinical Protocol Operations and Statistics", defined in `references/04-protocol-operations.md`. It generates Sections 8-11 of the clinical study protocol, which are the operational, assessment and statistical parts. Those four sections add efficacy and safety assessments, adverse event reporting, a statistical analysis plan that includes a sample size calculation, regulatory and operational considerations, and references. With them the protocol is complete, because earlier steps supply the rest: Step 2 produces Sections 1-5 and Step 3 produces Sections 6-7. The skill installs in Claude Code under the plugin ID `clinical-trial-protocol@life-sciences`.